A platform engineer at a software startup is writing an internal tool that copies an existing permission set for supervisors, trims it down and saves it. He wonders whether copying and trimming have special permissions of their own in Zoom Contact Center, where these sets are called roles.

According to the Zoom plugin's granular OAuth scopes reference, both reuse other scopes, the permission strings an app requests. Create a role and Duplicate a role both use `contact_center:write:role:admin`. Delete a role and Delete role privileges both use `contact_center:delete:role:admin`, so trimming privileges falls under the delete scope.

The other role endpoints have one scope each: `contact_center:read:role:admin` for Get a role, `contact_center:update:role:admin` for Update a role, and `contact_center:read:list_roles:admin` for List roles. The Zoom plugin is a partner-built Claude plugin in Anthropic's knowledge-work-plugins repository.